**Get Token Usage Over Time (`GET /v1/organizations/analytics/usage_report`)**

Get Token Usage Over Time is a Claude API endpoint at `GET https://api.anthropic.com/v1/organizations/analytics/usage_report`. It returns an organization's token usage across a date range, divided into time buckets of a minute, an hour or a day. Access is limited to organizations on a Claude Enterprise plan, and the API key must carry the `read:analytics` scope. The endpoint is one of the legacy Claude Enterprise usage and cost reports. For a new integration, Anthropic directs developers to `GET /v1/organizations/analytics/usage` in the Usage and Cost Analytics API instead.